A theater company group wants a single inventory of names, roles and effective settings across its five venues. Each venue is a linked Claude Enterprise organization under the same parent organization. The developer's first key has the right scope, `read:compliance_org_data`, yet it doesn't reach all five.

The place where the key is made decides this. On a new Enterprise Admin API key, Compliance API scopes reach all linked organizations only if the key is created at admin.claude.com. A new key created anywhere else doesn't get that reach, so the fix is a new key created at admin.claude.com with the same scope.

Two conditions still apply. Compliance API scopes work only while the Compliance API is on. An organization owner can select them only on a key for their own organization, so anything wider has to come from the primary owner.